According to the Content Mapping Reference of the pitch-deck skill (Pitch Agent plugin, Anthropic's anthropics/financial-services repository), pitch deck templates often include guidance in three forms. Instruction boxes are colored boxes of guidance text, often with a yellow background and white text. Placeholder text appears in [brackets] to show what to replace. Example content is sample material showing the expected format. The file's key distinction is that instruction boxes say what to do and should be reformatted or removed in the final output, while output areas are where the content goes.